Adaptive thinking lets a Claude model decide how much to think, with the effort parameter steering that decision. On Claude Opus 5.6 (`claude-opus-5-6`) it is always on, and effort is the control for thinking depth. The Claude API default for effort on this model is `medium`. Extended thinking is a different mode, found on earlier models, in which the developer sets `budget_tokens` manually.